In the Claude API, the `tools` array of a request holds tool definitions, and each one, whether Anthropic provides it or you define it yourself, can carry optional properties. There are six: `cache_control`, `strict`, `defer_loading`, `allowed_callers`, `input_examples`, and `eager_input_streaming`. Together they govern how a tool gets loaded, which callers may invoke it, and how its inputs are validated. Support is not uniform across tools. For example, `eager_input_streaming` works only on user-defined tools, `input_examples` is unavailable on server tools (those that run on Anthropic's infrastructure), and the wait tool takes only `cache_control`.